`batches.results` doesn't exist in the Claude API Ruby SDK. The method that returns the output of a Message Batch is `client.messages.batches.results_streaming`, which takes the batch ID. Calling `each` on its return value yields one entry at a time, and every entry exposes a `custom_id` and a `result`.

```ruby
client.messages.batches.results_streaming(batch.id).each do |entry|
  puts "#{entry.custom_id}: #{entry.result.type}"
end
```